**Team users in the Claude Console**

The Claude Console lets an organization add users to its team. This applies to organizations that build with the Claude API and have created a Claude Console account for that purpose. Adding users sits alongside the Console's other functions, which are creating API keys, setting up billing, and experimenting with Claude on the Workbench.